# How to test an MCP App's app tool in Claude on the web

An app tool is a tool registered in the script of an MCP App's view, where a view is one rendered instance of the app's UI in Claude. It lets Claude change what the view shows. These steps confirm that Claude can find and call such a tool, using a shopping list app whose `add_item` tool has the title **Add item**. App tools aren't available in every organization or conversation.

1. Add your server to Claude as a custom connector.
2. Start a new conversation with the unified Claude experience, which combines chat and Cowork. Look at the message box first: a choice between **Chat** and **Cowork** means that your account doesn't have the unified experience.
3. In the message box, set the permission setting to **Manual**.
4. Ask Claude to open the app, and include your connector's name in the message.
5. Send a second message that asks for a change, such as adding milk to the list.

An approval prompt for **Add item** should appear. It names the connector and shows the tool's `title`, or the tool's `name` when no `title` is set. Read the rest of it as a user would: the values Claude is sending, the tool's `description`, and its inputs are all readable there. After you allow the call, milk appears in the view.

The prompt has two other outcomes. If you decline, the tool isn't called, and Claude receives an error result that reports the refusal. The prompt can also offer **Always allow**, after which Claude can run that tool on later calls without asking. A missing prompt therefore isn't always a fault, because Claude skips it when a saved choice already applies to the call.